A parser written only for readable advice in `text` is incomplete once an application changes advisors midway, say from `claude-opus-4-8` (plaintext) to `claude-opus-5-6` (encrypted). Under the Claude Messages API's beta advisor tool, which lets an executor model consult an advisor model, such an application should support `advisor_redacted_result` as well as `advisor_result`. Take particular care where thinking blocks are in the conversation, since replacing the advisor counts as modifying `tools`. In Python, with the result block as a dictionary:

```python
field = {
    "advisor_result": "text",
    "advisor_redacted_result": "encrypted_content",
}.get(block["content"]["type"])
```